At a commercial print shop, agents on Claude Fable 5.2 prepare customer orders overnight. Lately they ask permission for trivial steps and park ordinary jobs. The morning shift struggles to follow the handoff summaries, and the logs show a few responses with `stop_reason: "refusal"`.

These are three separate topics in Anthropic's prompting guidance for Claude Fable 5.2. Approvals the agents don't need, and routine work put on hold, call for keeping caution from piling up. Where people read final reports or handoffs after long tasks, the aim is to make those reports easy to follow. A request that returns `stop_reason: "refusal"` falls under safeguard refusals. Some prompt fixes for this model involve removing lines from the system prompt or from the notes and rules that agents carry. Make such changes in new conversations only, because an altered earlier prefix can produce a 400 error.